When only the recent failures in a server log matter, the entire log does not need to enter Claude's context. Claude can write Python that calls your `fetch_logs` tool from the code execution container and reduces the text there:

```python
log_text = await fetch_logs({"server_id": "srv-01"})
errors = [line for line in log_text.splitlines() if "ERROR" in line]
print(f"Found {len(errors)} errors")
for error in errors[-10:]:
    print(error)
```

A count of matching lines and the final 10 of them are the whole output. The Claude API name for this approach is data filtering with programmatic tool calling, which depends on code execution tool version `code_execution_20260120` or later.